To apply an identity provider's session controls to the people able to alter tunnel settings, an organization using MCP tunnels on Claude Platform (research preview) should turn on SSO. The reason is where administration happens: service accounts, federation rules and the tunnels themselves are all handled in the Claude Console, so the admin sessions there are the ones that single sign-on needs to govern.